**Forum question: "My catalog database stores positions as 0 to 1000. Should I ask Claude for that scale?"**

*I send 3000x2000 product photos to the Claude API and want each logo's position on a 0 to 1000 scale.*

**Answer.** Ask for absolute pixel coordinates in the prompt and do the division yourself. Claude models in both image tiers described below do poorly when asked for normalized values.

You need to know which image those pixels describe. Claude reports positions on the image it processed. A photo inside the called model's long-edge and visual-token limits is not resized, so the numbers apply to your file as is. A larger photo is downscaled first, keeping its aspect ratio, and the numbers need converting. (An image costs `ceil(width / 28) * ceil(height / 28)` visual tokens.)

Your photos exceed both tiers:

| Model called | Long edge | Visual tokens | 3000x2000 becomes |
|---|---|---|---|
| Claude 4.7 and later (high-resolution) | 2576 px | 4784 | 2352x1568 |
| Any other model (standard) | 1568 px | 1568 | 1344x896 |

In Python, clamp first, then scale by original over resized:

```python
def convert(x, y, original, resized):
    (ow, oh), (rw, rh) = original, resized
    x, y = min(max(x, 0), rw), min(max(y, 0), rh)
    x_original, y_original = x * ow / rw, y * oh / rh
    return x_original * 1000 / ow, y_original * 1000 / oh
```

A standard-tier model answering (672, 448) maps to (1500, 1000) on the photo, stored as (500, 500). Passing the high-resolution size by mistake stores roughly (286, 286), and nothing warns you, so take `resized` from the model that actually served the request.

Claude also pads images up to multiples of 28. Keep that padded size out of the divisor, and don't add the padding to your photos yourself.